**Q: I've got a helper tool that only my widget calls, to fetch images. It shows up in Claude's tool list and I'd rather it didn't. Is there a setting? And how does the host know which widget belongs to a tool in the first place?**

Both are handled by `_meta.ui.*` keys placed on the tool, according to Anthropic's `build-mcp-app` skill for MCP apps (MCP servers that also serve interactive widgets).

To hide the helper, set `visibility: ["app"]`. This removes a widget-only helper tool, such as a geometry or image fetcher that the widget calls via `callServerTool`, from Claude's tool list.

The link between a tool and its widget is `resourceUri`, which names the `ui://` resource the host renders for that tool's results:

```typescript
_meta: { ui: { resourceUri: "ui://widgets/contact-picker.html" } },
```